**Organization default model: who sets it and how long it lasts**

The organization default in Claude Enterprise is a model that the organization picks itself as the starting point for new conversations, replacing Anthropic's default. Three kinds of role holder can set it: an Owner, a Primary Owner, or someone on a custom role that has the Identity & Access permission. Once set, it holds through model releases. A newly released model does not displace it, and it stays in place until it is changed.